The `version` field of an agent in Claude Managed Agents (beta) tracks changes to that agent's configuration. It starts at 1, so the response to creating an agent includes `"version": 1`. The number then increments each time an update changes the agent, which makes 2 the value after the first such update.